**Does it matter where I put the script that `GIT_SSH_COMMAND` points to on a Claude Code self-hosted runner? I was going to drop it somewhere handy in the workspace.**

It matters. Keep any program named in `GIT_SSH_COMMAND` or `GIT_ASKPASS` in a location sessions can't write to, and do the same for any key or file on that program's command line. The reason is that the runner's own git runs the program when it clones or fetches, while sessions execute model-directed code. A session-writable script would be something a session could change and the runner would then run.

The same rule covers the hooks directory and the wrapper script. Self-hosted environments are in public beta on Team and Enterprise plans.